Awaiting `.Aggregate()` on a stream in the Claude API C# SDK yields the final `Message` that the SDK has built, with its content, tool inputs, stop reason and usage. With `client` as the SDK client and `parameters` as a `MessageCreateParams`, the whole call fits on one line:

```csharp
Message message = await client.Messages.CreateStreaming(parameters).Aggregate();
```

This form suits code that wants just the finished message. It counts as a pass over the stream, so adding a separate loop over the same stream would send another request.